`pluginDelivery: 'initialize'` is a setting added in version 0.3.261 of the Claude Agent SDK for TypeScript. It sends the `plugins` value over stdin, so the launch command line no longer grows with the number of plugins. The release reported this as a fix for start failures on Windows when many plugins were configured.

```ts
{ plugins, pluginDelivery: 'initialize' }
```